**Q: If we move Claude Code to Microsoft Foundry or Amazon Bedrock, do we lose image input, PDFs, or extended thinking?**

No, as long as the provider offers the model you want to use. Vision, PDF input, and extended thinking are capabilities of the Claude model rather than features of Claude Code, so they work on every provider that offers that model.

This sets them apart from Claude Code features that do depend on how you authenticate. Fast mode, for example, is unavailable on both Amazon Bedrock and Microsoft Foundry. For vision, PDF input, and extended thinking, the thing to check is model availability. The Model configuration page and the Models overview list which Claude models and context-window sizes are available per provider and region.